**Is there a setting to make Claude Managed Agents webhooks include the whole object in the body? Mine are tiny.**

The small body is by design. A webhook event from Claude Managed Agents (beta) returns the event `type` and the `id`, and leaves out the full object. Once your handler has those two values, it makes a `GET` request for the session, vault, deployment or other resource to read the details.

Two benefits come from this. Every delivery stays small, and a delivery that gets retried later cannot hand you an outdated copy, because you read the object at the time you process the event. Deletion events such as `session.deleted` are the exception: no object is left to fetch, so treat the event as final.